Jane Street is bringing AI agents deeper into its research as their results become more reliable, according to Anthropic's case study on the trading firm's use of Claude. Use has also spread well beyond the research teams. The example given is design: the firm's designers often write production-ready code for features and hand it directly to developers to merge.